# Onboarding memo: how our team handles `ant` CLI profiles

Welcome aboard. You will call the Claude API from your laptop with the `ant` CLI, which keeps each sign-in under a named profile. Here is what we ask new developers to know in their first week.

**Learn three commands.** They work on profile state directly:

```bash
ant profile list
ant profile get --profile other-ws
ant profile set workspace_id wrkspc_01... --profile other-ws
```

Replace `other-ws` with your own profile's name. The `set` line is incomplete until you run `ant auth login` under the same profile, because only then does the profile's token match the new workspace.

**Look before you edit.** When a colleague asks how your profile is configured, run `ant profile get` with `--profile`. It shows that one profile and modifies nothing.

**Expect profiles to remember.** A profile holds on to the organization and workspace from its first sign-in and reuses them later. If you get reassigned, you can sign in under a new profile. You can also keep the old name: write `organization_id` or `workspace_id` with `ant profile set`, then sign in once more. Credentials issued before a `workspace_id` edit stay tied to the old workspace until that sign-in happens.

**Keep browser sign-ins on your own machine.** `ant auth login` is intended for local development and scripting. Anything that we run in CI, on a server or in a container authenticates with Workload Identity Federation (WIF), the non-interactive option. You will come across it in the profile configuration file too, which has a federation block.